**Q: Sorry if this is basic. Each new user message makes my Claude request different from the last one, so doesn't the cache miss every time?**

No, because prompt caching on the Messages API resumes from a prefix, the opening stretch of the prompt. Adding to the end leaves that stretch alone. Suppose your request has four `cache_control` breakpoints, on the tools, the instructions, the RAG (retrieved) documents and the conversation history. When the next request appends a turn and arrives within the cache lifetime, all four cached segments are reused.

The condition is that nothing earlier was changed. If you also reworded the instructions or replaced a document, that segment and everything following it would be invalidated, and only the segments ahead of the change would be read from the cache.